**Q: A teammate says only Opus can do parallel tool calls and that we'd lose them by moving to Haiku. True?**

Your teammate is mistaken. Parallel tool use (Claude calling multiple tools in a single response) is supported on two Haiku models and across several other families. The supported IDs are:

- **Haiku:** `claude-haiku-5-5`, `claude-haiku-4-5-20251001`
- **Sonnet:** `claude-sonnet-5-6`, `claude-sonnet-5-5`, `claude-sonnet-5`, `claude-sonnet-4-6`
- **Opus:** `claude-opus-5-6`, `claude-opus-5-5`, `claude-opus-5`, `claude-opus-4-8`, `claude-opus-4-7`, `claude-opus-4-6`, `claude-opus-4-5-20251101`
- **Fable:** `claude-fable-5-2`, `claude-fable-5-1`, `claude-fable-5`
- **Mythos:** `claude-mythos-5-2`, `claude-mythos-5-1`, `claude-mythos-5`, `claude-mythos-preview`

Support doesn't mean identical frequency. Claude Fable 5.1, for one, may issue fewer parallel tool calls than earlier models, most noticeably in long agent loops where the next reads are only implied.